**Q: We're verified for Mythos access. Where can we run Claude Mythos 5.2, and does it get a fresh rate limit?**

Claude Mythos 5.2 (`claude-mythos-5-2`) is available on the Claude API and on Claude Models on Google Cloud (Anthropic managed). It is not listed for Claude Platform on AWS, and for any other platform you should confirm availability on the model's documentation page before building there.

The rate limit is not fresh. Claude Mythos 5.2 shares one combined limit with Claude Mythos 5.1 and Claude Mythos 5, so traffic to any of the three counts against it. Claude Fable 5.2 works differently: its limit is separate from the one shared by the older Claude Fable 5.1 and Claude Fable 5.